When a Claude Code self-hosted runner logs `no child output for <n> — releasing` and lets go of a session mid-turn, one possible cause is a dropped variable. A turn can begin before the session's Claude Code child process has initialized, and in that case the child sends the runner regular reports that it's alive. The runner sets their spacing, in milliseconds, through `CLAUDE_RUNNER_ALIVE_EVERY_MS`. Wrapper scripts that construct a fresh environment for the child must include it. The variable works only with v2.1.309 or later on the runner and on the child. Self-hosted environments are a public beta for Team and Enterprise plans.